learn-from-top-listings is a skill included in Keyword Research for Etsy, a Claude marketplace plugin. For a given search phrase, it shows how the top Etsy listings write their titles and tags and what they charge. It also finds words for the seller's own product. The plugin's listing says the skill is to be used when a seller asks what ranks for a keyword.